Late in preparing an outline, an associate knows the gist of what a witness said at an earlier session but cannot locate the page or the precise wording. She still wants the point in the draft.

For this case the deposition-prep skill in Anthropic's litigation-legal plugin (claude-for-legal repository) tells Claude never to fill the gap. Claude is to paraphrase without quotation marks and attribute clearly, in this form:

```
Witness previously testified that X [verify against record — Tr. p. __].
```

It also marks the placeholder:

```
[verify exact quote — record cite pending]
```

Every `[verify exact quote]` must then be flagged in the reviewer note, so the reviewing lawyer sees which passages remain unchecked. The skill's reason is that an invented prior statement destroys an impeachment once the witness disavows it and the transcript offers no support.